`inference_token refresh failed` is the line a Claude Code self-hosted runner logs when it can't fetch a fresh `CLAUDE_CODE_OAUTH_TOKEN`, the session's short-lived token. The line says when the retry will happen, and retries continue for as long as the session runs. The runner fetches a new token when a turn ends with a 401 or 403 from the Anthropic API, but it doesn't retry that turn. Before v2.1.274, it stopped after a few attempts, and turns failed with 401 until the next scheduled fetch. Self-hosted environments are in public beta on Team and Enterprise plans.